Strict failure is the safety net for a shipping-label assistant: `prefix_mismatch_behavior` is `"error"`, so any rewrite of history should be loud. When Claude Fable 5.1 is unavailable, the code falls back to an older model and also shortens an earlier message. The request succeeds, and the developer concludes that the trim was safe.

It was only hidden. In preserved thinking, `"error"` governs the prefix check, which looks for edits before a replayed `thinking` block. The model check runs first, and a block that the older model cannot read is dropped without being judged. The request reports just `model_binding_mismatch`; as of 2026-09-03, a downgrade combined with an edit returned 200 in both `"error"` and `"drop_block"` modes.

The edit stays in the history, concealed for that one request. The next Claude Fable 5.1 turn fails with a 400, so the fallback code must stop trimming.